**How many simulators Claude starts on its own**

A startup's lead engineer, Amara, has two Claude conversations testing a delivery app on two simulated phones. She wants to start a third and wonders whether she must boot another device by hand first.

In Claude Code Desktop, when other sessions are using every running iOS simulator, the outcome depends on a limit of about one running simulator per 8 GB of the Mac's memory. A simulator with some iOS services turned off, which the app can do to save memory, counts as half. Below the limit, Claude boots another simulator. Amara's 32 GB Mac allows about four, so she has room.

This is part of the iOS Simulator pane, in public beta on macOS for Pro, Max, Ultra, Team, and Enterprise plans, excluding HIPAA-configured Enterprise organizations and third-party providers.